**Q: The setup container is going to create my Claude Platform MCP tunnel, so I never see the tunnel creation screen. How does it get permission?**

Create the federation rule yourself on the Workload identity page of the Claude Console, at `platform.claude.com/keys/workload-identity`. That is the route for the case where the setup component creates the tunnel, and it lets the component authenticate through Workload Identity Federation.

The other route applies when you create the tunnel in the Console: turn on **Set up programmatic access** during creation.

Whichever you choose, write down two values, because the setup component needs both: the federation rule ID, which starts with `fdrl_`, and your organization ID. MCP tunnels on Claude Platform are in research preview, so you need to have requested access first.